Two sticky notes sit on the monitor of a developer building a sheet-music organizer: `agent_toolset_20260401` and `managed-agents-2026-04-01`. She wants Claude to rename and search score files on its own, and she has forgotten which string goes where.

Both belong to Claude Managed Agents, which is in beta, and they do different jobs. The required beta header is `managed-agents-2026-04-01`. Beta headers give access to experimental features and new model capabilities before those become part of the standard API, and this is the one that the agent toolset requires.

The other string, `agent_toolset_20260401`, is not a header. It enables the full agent toolset when an agent is created, and that toolset holds the built-in tools her organizer would use, including `bash`, `glob` and `grep`. A quick way to tell them apart: the header value has hyphens, while the toolset name has underscores.